# Worked Example: One Contract Through the material-contract-schedule Skill

This example follows a hypothetical customer contract through the late stages of the material-contract-schedule skill in the corporate-legal plugin (anthropics/claude-for-legal). Assume the contract is the first entry under sub-part (a), Customer Contracts, of Schedule 3.X. It has a change-of-control (CoC) provision at §12.2 that requires consent, and it also creates a lien.

**The schedule entry.** The skill's format template for an entry reads:

```markdown
1. [Agreement Title], dated [date], between [Target] and [Counterparty].
   [Brief description if the format calls for it.]
   [VDR: path]
```

The last line is the VDR (virtual data room) cite. The skill's pre-delivery cross-check requires such a cite on every entry, so that buyer's counsel can locate the underlying document. If this entry lacked one, it would not pass.

**The consent row.** Since consent is required, the contract gets a row in the consent tracking overlay, the skill's internal table of needed consents. The template has six columns and one sample row:

| Schedule # | Counterparty | Consent required | Status | Owner | Due |
|---|---|---|---|---|---|
| 3.X(a)(1) | [name] | Yes — CoC §12.2 | Requested | [name] | [date] |

The Schedule # value ties the row to the entry above. This table feeds closing-checklist.

**The lien.** The cross-check also requires the schedule to be consistent with the purchase agreement's other reps (representations). A contract on Schedule 3.X that creates a lien should appear on the liens schedule as well, so the check for this contract is whether it is listed in both places.